Ines builds payment services and wants to see, turn by turn, whether Claude Code is reusing her long conversation or reprocessing it. Prompt caching is the mechanism that lets the API reuse content it already processed, and the API reports two token counts about it on every response.

`cache_creation_input_tokens` counts tokens written to the cache on that turn, which are billed at the cache write rate. `cache_read_input_tokens` counts tokens served from the cache on that turn, billed at the model's cached token rate, which is below the standard input rate.

The most direct way for Ines to watch both numbers live is a statusline script that reads the `current_usage` object in Claude Code and prints the two fields as she works.